**Putting together a reading list for my team on Claude Fable 5.1 and Claude Mythos 5.1. I left two slots for safety write-ups, one per model. What links go in them?**

One slot is enough, because Anthropic published a joint system card for the pair. A single document handles both Claude Fable 5.1 and Claude Mythos 5.1, and its URL carries both names:

https://www.anthropic.com/claude-fable-5-1-mythos-5-1-system-card

The two models are closely related. Claude Mythos 5.1 has the same capabilities, specifications and pricing as Claude Fable 5.1, but it is offered only to organizations verified through Anthropic's verification programs, such as the Cyber Verification Program. Note that the card is hosted on www.anthropic.com, not on the platform.claude.com documentation site.